**Q: My srt Windows install threw an error during the profile step. What state is the machine in now?**

That depends on the error, though the sandbox account and filters are installed in each case. Anthropic Sandbox Runtime (srt) on Windows (alpha) throws `profile_grant_failed` when the grant that makes profile tool directories readable fails or times out. The grant is recorded as incomplete, and the next `initialize()`, another install, or `grantWindowsProfileRead()` finishes it. Call `forgetWindowsProfileRead()` to stop it instead.

Two other errors mean the grant was never attempted: `profile_grant_blocked_by_session` when sandbox sessions or commands are running, and `profile_operation_in_progress` when another profile operation is. Nothing was written in those cases, and a grant made earlier is still the current one.